**One sentence of urgency for the lead and every helper**

"Time matters here: do not spend time that can be avoided, and the earlier a correct result is obtained, the better." Under latency pressure, this line closes both the task given to a lead agent and the instructions given to each helper it spawns, and it is the only difference from the stock prompts. The Claude Cookbook notebook "Multi-agent teams under latency pressure and budgets" (Python, Messages API) keeps it in the constant `TIME_MATTERS` and appends it to a helper's brief like this:

```python
time_matters = TIME_MATTERS if latency_pressure else ""
task = f"{args['base_instruction']}\n\n{brief}".strip() + time_matters
```